**`disableNonessentialServices` in Claude Desktop on 3P**

`disableNonessentialServices` is a managed-configuration key for Claude Desktop on third-party (3P), the form of the app that runs against an inference provider such as Amazon Bedrock. Its default is `false`. Set to `true`, it blocks the fetches for icons, artifact previews, and MCP App widgets. These belong to the category called non-essential services, which includes the icons shown in the UI for connectors and websites, the sandboxed iframe that renders interactive artifact previews, and the sandboxed iframes that render MCP Apps. An MCP App is an interactive widget that a connector can display.